"Hindsight shortcuts" is the first question in the Presentation Pass Prompt, which Anthropic's math-olympiad skill gives to a fresh subagent that rewrites a verified proof. It asks: "Now that you know the answer, is there a 3-line argument?" The discoverer built machinery in order to find the key step, whereas the subagent already has that step, so the prompt asks whether the machinery can be discarded. Its classic case is a long case-bash that, in hindsight, collapses once the invariant is spotted.